A one-time card is what Claude Duet pays with whenever it makes a purchase through Shop Pay, Shopify's wallet. The card works only for that one purchase, and it is scoped to the amount that the user approved. Each purchase gets its own one-time card. Shop Pay payments are available only in Claude Duet, which is a research preview for Pro and Max plans in the US.